The TextToQuant plugin in the Claude marketplace, which backtests trading strategies written in plain English, is for research and education only. Its listing states that "nothing is traded and nothing is sold inside Claude." As for cost, runs bill from the same plan and credits as the user's TextToQuant account.